Grace works on a Windows laptop inside a company network where traffic goes through a proxy. An internal host should be reached directly, so she keeps turning the proxy off and on. She also saves every screenshot to disk before showing it to Claude Code.

Claude Code 1.0.93 (August 26, 2025) addressed both chores. It added support for the `NO_PROXY` environment variable, which bypasses the proxy for specified hostnames and IPs. Grace puts the internal hostname or IP address in `NO_PROXY` and leaves her proxy switched on.

The same release added a Windows shortcut, alt + v, for pasting images from the clipboard. She can copy a screenshot and press alt + v in Claude Code with no saved file in between.